Balyasny Asset Management evaluates a new AI model in two settings: on its own, and inside the firm's agentic environment with the same tools, files and requirements that its users have. As Chief AI Officer Charlie Flanagan described it in September 2026, the firm asks whether the model can plan the work, choose and use the right tools, find and analyze evidence, recover from errors, check its intermediate results and produce a grounded deliverable. It also looks for specific failure modes, such as numerical errors, missed coverage, unsupported conclusions and retrieval problems.